A solo game developer keeps an eye on how much Claude Code he uses each week. He is tempted to run a vulnerability check after every small edit and asks whether those checks are free. They are counted. Anthropic's Jul 22, 2026 changelog entry for the Claude Security plugin, a beta plugin for Claude Code that finds and verifies vulnerabilities and drafts patches, states: "Each scan counts toward your usage." That applies to every scan he runs with the plugin. Since the plugin can check a whole codebase or only his changes before a commit, he can decide which kind of scan he needs and how often, knowing that each one adds to his usage.